To add logging, Wen wrapped the component that continues unfinished answers inside a middleware of her own. Afterwards, her server-kept conversations stopped continuing and her tool loops ignored the limit she had set.

`BetaAutoResumeMiddleware`, a beta feature of the Anthropic Ruby SDK, has to be added to `middleware` directly:

```ruby
client = Anthropic::Client.new(middleware: [Anthropic::BetaAutoResumeMiddleware.new(max_resumes: 3)])
```

Installed this way, a message thread (the beta helper created with `client.beta.messages.thread`) resumes its turns within the same limits. Wrapped in another middleware, threads do not resume and tool runners ignore its limits.

Some requests are outside its reach however it is installed: requests that set `thread` themselves, `count_tokens` and batches. If one of these needs the `resumption-2026-10-08` beta, Wen passes it explicitly with `betas: ["resumption-2026-10-08"]`.